**Q: I'm not a lawyer. I assume the closing-checklist skill makes me get attorney sign-off before it gives me any output, even a status report?**

No, the check is narrower. The consequential-action gate in the closing-checklist skill (Anthropic's claude-for-legal corporate-legal plugin) applies before a "ready to close / all CPs satisfied" certification or a closing memo, where CPs are conditions precedent. At that point Claude is told to read `## Who's using this` in:

```
~/.claude/plugins/config/claude-for-legal/corporate-legal/CLAUDE.md
```

If the role is Non-lawyer, Claude is to ask whether you have reviewed this with an attorney, and not to produce the final certification without an explicit yes. Status tracking and "what's blocking" reports do not require the gate.